`destination_origin`, on the Compliance API's `claude_file_exported` activity, gives the scheme, host and port of the storage a file was sent to, e.g. "https://upload.example.com". The path and query are never included. It is set when `export_destination` is "connector", unless the organization has a customer-managed key. If the host could contain a key or token, it is swapped for the connector's listed upload host that it matched, such as "*.example.com". When that listed host could contain one too, "credential-redacted.invalid" is used. Scheme and port are kept in both cases.